Before approving any major upgrade, an engineering manager at a game studio asks for a short list of everything that might break. This week's request came from a tools programmer who wanted to adopt version 1.0.0 of Anthropic.Mcp, a package in the Anthropic C# SDK, for the studio's C# editor tooling.

The list had two items, because the Anthropic.Mcp 1.0.0 release of 2026-10-21 contained two breaking changes. First, it added support for the new API version 2026-10-21, a change that was also announced as the release's feature. Second, it set a new minimum dependency: the package began requiring `Anthropic` 13.0.0 or later.

The manager turned these into two tasks. The programmer would confirm that the project referenced `Anthropic` at 13.0.0 or above, and would then test the tooling on Anthropic.Mcp 1.0.0 before merging.